**How low can I go when adjusting the spend cap mid-run in Claude Managed Agents? The session has used about $12 of its $25.**

Anywhere above what it has already consumed. A budget update in the Claude Managed Agents beta (`managed-agents-2026-04-01`) can move the cap up or down, and the floor is the session's consumed list cost: the new `max_list_cost` must exceed that figure. With exactly $12.00 consumed, a cap of $15.00 qualifies, while $12.00 or $10.00 does not. Send the change to `POST /v1/sessions/$SESSION_ID`, with the amount in cents as an integer string:

```json
{ "budget": { "type": "limit", "max_list_cost": { "amount": "1500", "currency": "USD" } } }
```

The same request shape raises the cap, for instance with "4000" for $40.00. It applies only to a session that was created with a budget and still has it.